**Human review plus Claude review in Claude Code: when to use both**

A human review (you reading the diff of removed and added lines) combined with a Claude review (such as Claude Code's `/code-review`) is called for in these situations:

- The change is bigger than you could hold in your head.
- It touches something sensitive or does something destructive.
- You are about to hand the work to a teammate.

A simple, one-line change often needs a quick glance at the diff and nothing else.